**New to Claude Code here. I spent ten turns on an approach that went nowhere. Should I `/compact` to clean it up?**

Use `/rewind` to go back to an earlier turn instead. Rewinding cuts the conversation back to a prefix that is already in the prompt cache, whereas compaction replaces your history with a summary and has to build a new cached prefix. For a path you want to abandon entirely, that makes `/rewind` the better choice.

`/compact` suits context you no longer need while the work continues. Run it yourself at a natural break, such as between two tasks, and you decide when its overhead lands. Otherwise auto-compaction may trigger in the middle of a task.